**Could someone show a minimal fail-fast loop for the Anthropic Python tool runner? One broken tool should end the job.**

Fetch the tool results yourself inside the beta tool runner's loop and check the error flag. Here `my_tool` is a function defined with `@beta_tool`.

```python
import json
import anthropic

client = anthropic.Anthropic()
runner = client.beta.messages.tool_runner(
    model="claude-opus-5-6",
    max_tokens=1024,
    tools=[my_tool],
    messages=[{"role": "user", "content": "Run my_tool with the query 'hello'."}],
)

for message in runner:
    tool_response = None
    if message.stop_reason == "tool_use":
        tool_response = runner.generate_tool_call_response()

    if tool_response is not None:
        for block in tool_response["content"]:
            if block.get("is_error"):
                raise RuntimeError(f"Tool failed: {json.dumps(block['content'])}")

    print(message.content)
```

The call happens only when the stop reason is `tool_use`. It yields a dict of the form `{"role": "user", "content": [...]}`, so each block is read with `block.get("is_error")`. If you later want Claude to deal with failures, log the error in place of the `raise` and the loop carries on.